To get snapshot pushes working quickly, a game studio's build lead plans to hand the cleanup script a powerful token that can write to every repository. He reasons that only his script will ever touch it. On a Claude Code self-hosted runner (public beta on Team and Enterprise plans), that assumption is unsafe.

Lifecycle hooks such as `post-session` are scripts that the runner executes around a session, and git inside them reads configuration files that a session can write. A credential helper or filter driver named in one of those files runs with the hook's privileges, and settings there can change where a push goes, whatever remote the hook names.

Treat any credential that the hook gives git as one a session can obtain. Mint it so that it can do no more than the intended push, such as the push to a rescue branch.